**Reading the Composer dependencies of a PHP project that calls Claude**

A project's install command shows how it uses the Anthropic PHP SDK, the library that gives PHP 8.1.0+ applications access to the Claude API. Consider this line:

```bash
composer require "anthropic-ai/sdk" "guzzlehttp/guzzle:^7" "google/auth"
```

The first package is the SDK. On Packagist, the registry that Composer installs from, it is published as `anthropic-ai/sdk`. The source code lives under a different name, in the GitHub repository `anthropics/anthropic-sdk-php`, so the repository name is not the one to give Composer.

Guzzle, the second package, is the recommended PSR-18 HTTP client, because the SDK configures it for streaming without further setup.

The third package points to a cloud platform. Two of the SDK's platform clients are in beta, and each has a soft dependency, an extra package that the client needs in addition to the SDK. `google/auth` serves `Anthropic\GoogleCloud\Client`, the client for Claude Models on Google Cloud (Anthropic managed). A project on Claude Platform on AWS would list `aws/aws-sdk-php` instead, for `Anthropic\Aws\Client`.

The installed SDK version carries information too. Every Claude API request uses an API version, and the PHP SDK sends the one that was current when its major version came out. Release 1.0.0 is the earliest to use `2026-10-21`.

Version numbers follow SemVer (semantic versioning), with one stated policy on types. PHPDoc type definitions are annotations with no effect at runtime, and the SDK treats improvements to them as non-breaking changes. Such an improvement can therefore ship without a new major version.